**Error `tool_result` for the computer use tool, by example**

An error `tool_result` is how your application reports a failed action to Claude when using the computer use toolset (`computer_toolset_20260801`) on Claude Platform. It travels in a user message, sets `is_error` to `true`, briefly describes the problem in `content`, and includes `"toolset_name": "computer"` just as a successful member result does. Here a screenshot capture has failed:

```json
{
  "role": "user",
  "content": [
    {
      "type": "tool_result",
      "tool_use_id": "toolu_01A09q90qw90lq917835lq9",
      "toolset_name": "computer",
      "content": "Error: Failed to capture screenshot. Display may be locked or unavailable.",
      "is_error": true
    }
  ]
}
```